**One setting for channel and DM access to Claude**

Restricting who can use Claude in Slack covers direct messages as well as channel conversations, and both are handled by the same control. That control is the Claude Tag access toggle. Team organizations find it named **Restrict to your organization**, while Enterprise organizations see **Restrict to roles with Claude Tag access**. Slack Connect channels are a Team plan exception, since the Team toggle does not always demand sign-in in them.